**Keeping proof that the agreement was accepted**

Download the agreement from the Claude Console's **HIPAA compliance** card after accepting if even one workspace has a customer-managed encryption key, since Anthropic might not email a record in that case. Otherwise, on Claude Models on Google Cloud (Anthropic managed), the record goes by email to the account setup address. A second address in the same domain can get a copy when it's supplied ahead of acceptance, unless the setup address is with a public email provider. The agreement in question is Anthropic's Business Associate Agreement (BAA).